One conversation with a car-sharing app's assistant can include a question about fuel rules, a lookup of the nearest vehicle and a request to extend a booking. The developer wrote a single broad instruction, "help members," and cannot tell which part is failing when complaints arrive.

Anthropic treats customer support chat as several different tasks wrapped in a single customer interaction, ranging from question answering to information retrieval to taking action on requests. Before building with Claude, a developer should break the ideal interaction into every task that Claude should be able to perform.

The resulting list does two things. It ensures that Claude can be prompted and evaluated for every task, and it shows the range of interactions to account for when writing test cases. For the car-sharing chatbot on the Claude API, fuel questions, vehicle lookups and booking changes each become a separate entry.